Rafael's scheduling assistant receives a different short question from every user, so he concluded that Claude has nothing to reuse between requests. Each call, though, also carries the same lengthy instructions and the same set of tool descriptions.

Those repeated parts are where prompt caching usually pays off. Claude's cache breakpoints are not restricted to text blocks in messages; they can also go on system prompts and tool definitions. These are the most common caching opportunities because they rarely change between requests. Rafael can add `"cache_control": {"type": "ephemeral"}` to his last tool definition, to a text block in his system prompt, or to both. The user questions keep varying after those breakpoints without affecting the match, as long as everything up to each breakpoint stays identical and reaches the model's minimum length.